**Q: Checkboxes and dropdowns in the Claude Messages API browser toolset: which action sets them, and what value does it take?**

Use `form_input`. This browser action, whose input type is `BrowserFormInputInput`, sets the value of a form element directly. It covers four kinds of element: input, textarea, select and checkbox.

The value you supply depends on the element. A checkbox takes a boolean. A select element, the usual dropdown, takes either an option's value or an option's text, so both ways of naming the choice are accepted.

The call appears as a `BrowserFormInputToolUseBlock` with `name: "form_input"` and `toolset_name: "browser"`. File-input elements have a separate action, `file_upload`, which sets such an element to one or more files.